**What the SDK adds to an EFS storage request, and what the caller adds**

Enterprise Frontier Safeguards (EFS), in beta, offers customer-owned storage, which keeps a workspace's Sealed Safety Data in a bucket in your own cloud account. Scripts that manage it through the Claude Admin API split the work of preparing a request with the Anthropic SDK, whether the language is Go, Java, PHP, Ruby or Rust.

The caller supplies the credential: an access token that carries the `org:admin` scope and belongs to an account with the admin role. The token goes into one environment variable, and another variable has to be cleared, because an SDK that finds both set sends the API key:

```bash
export ANTHROPIC_AUTH_TOKEN="<your access token>"
unset ANTHROPIC_API_KEY
```

The caller also renews the token. It is short-lived, and a 401 error is the signal to get another.

From there, the SDK transmits the credential and the `anthropic-version` header without any header code from you.

The beta header is the one item whose owner changes with the request:

| Request | Who provides `efs-2026-10-01` |
| --- | --- |
| External Storage requests (External Storage is Anthropic's record of your bucket) | The SDK, as `anthropic-beta: efs-2026-10-01` |
| Workspace requests that set `inference_data_privacy`, such as attaching or detaching storage | You, by passing the value to the SDK |

A script can therefore register a bucket with no mention of the beta value, yet it must pass that value explicitly when it reaches the step that attaches the storage to a workspace.